# How to port custom auth flows and event hooks to the `anthropic` Python SDK 1.x

Use these steps when a project plugs its own HTTP middleware into the `anthropic` Python SDK. SDK 1.x replaces `httpx` with `httpx2`, an API-compatible maintained fork with the same classes and behaviour, so the port changes where names are imported from.

**1. List every piece that reaches the SDK.** Include `Auth` flows, custom `BaseTransport` subclasses, the inner `HTTPTransport()` inside any wrapper transport, and the type annotations on `event_hooks` callables. Converting only the object given to `Anthropic(...)` is not enough. A wrapper whose inner transport is still old `httpx` passes `httpx.Response` objects up to the SDK.

**2. Cross off plain values.** Arguments such as `timeout=30.0` and `max_retries=3` need no edit, since the switch concerns only `httpx` objects sent to or returned by the SDK.

**3. Alias the import in SDK-only modules.** When a module uses `httpx` for nothing but the SDK, one line re-bases everything in it:

```python
import httpx2 as httpx  # was: import httpx
from anthropic import Anthropic, DefaultHttpxClient

class ProxyAuth(httpx.Auth):
    ...

def log_response(response: httpx.Response):
    ...

client = Anthropic(
    timeout=httpx.Timeout(60.0, connect=5.0),
    http_client=DefaultHttpxClient(proxy="http://proxy.example", transport=httpx.HTTPTransport(retries=1)),
)
```

Here `ProxyAuth` stands for the project's auth flow and `log_response` for an event hook. Both now refer to `httpx2` types with no further edits, as do the timeout and the transport.

**4. Import both libraries in mixed modules.** If the module also calls other services with `httpx`, keep `import httpx`, add `import httpx2`, and rename only the SDK-bound references, for example `class ProxyAuth(httpx2.Auth)`.